**Is there an API call that shows my organization's compliance configuration?**

*I'm an admin scripting some checks against the Claude API. Which endpoint returns our compliance settings?*

Use Get Compliance Settings: `GET /v1/organizations/compliance_settings`. It retrieves your organization's Compliance Settings, and the Claude API reference files it under the beta organization endpoints. The response is a `BetaComplianceSettings` object whose `state` field tells you whether the Compliance API is enabled for the organization. A basic request looks like this:

```bash
curl https://api.anthropic.com/v1/organizations/compliance_settings \
    -H 'anthropic-version: 2026-10-21' \
    -H "Authorization: Bearer $ANTHROPIC_API_KEY"
```